Imagine a collection of sublease agreements and a user who asks which ones cover early termination. One way to handle this starts before the ranking: have Claude condense every agreement into a short summary. With those in hand, give Claude the user's question and have it rank each summary by relevance to that question. Summarizing every document and then ranking the summaries against the query is the advanced retrieval-augmented generation (RAG) approach known as summary indexed documents.